**Debugging a Ruby integration with Claude, and I'd love to dump a response to YAML or JSON. Must I convert it myself?**

No conversion code is needed. Parameter and response objects in the Anthropic Ruby SDK inherit from `Anthropic::Internal::Type::BaseModel`, which supplies helpers such as `#to_h`, `#deep_to_h`, `#to_json`, and `#to_yaml`:

```ruby
anthropic = Anthropic::Client.new
message = anthropic.messages.create(
  max_tokens: 1024,
  messages: [{role: "user", content: "Hello, Claude"}],
  model: Anthropic::Model::CLAUDE_OPUS_5_6
)

puts(message.to_yaml)
puts(message.to_json)
```

Two more conveniences from that base class help with debugging. Pretty-printing works on instances and on the classes themselves. Equality is structural, so if two API calls return the same values, comparing the responses with `==` gives true.